Starting from one of MCP's authorization example servers, the one with a single `add` tool at `http://localhost:3000/mcp`, Chen points it at his company's identity provider. Every request fails. When he inspects the token, it is a random-looking string that doesn't decode into claims.

The example servers, written in TypeScript, Python and C#, need signed JWT access tokens. As given, they accept JWTs signed with RS256. A token in another format can't be validated the way they do it.

Chen has two paths. He can choose an authorization server that issues signed JWT access tokens and keep the example's approach. If he stays with a provider that issues another format, his MCP server needs another way to validate tokens, such as the vendor's SDK or an introspection endpoint. Token format is one of the points to check before choosing an authorization server.